`$CLAUDE_HEALTHCARE_DATA` is the environment variable that overrides the parent directory where the fraud-detection skill in Anthropic's Claude for Healthcare plugin keeps its files. By default, all fetched data and run output land in `~/.claude/data/healthcare/fraud-detection/`, and they are never written under the plugin install path. The skill's quickstart sets the variable with a fallback to the default parent:

```bash
export CLAUDE_HEALTHCARE_DATA="${CLAUDE_HEALTHCARE_DATA:-$HOME/.claude/data/healthcare}"
```